Kwame manages renewals for a payroll services company. He already knows who his customers are, so plain lookups matter less to him than deeper study of an account and suggestions about whom else to contact. He asks an administrator which parts of their Claude setup cover that.

The administrator points to six research and recommendation tools in the ZoomInfo connector for Claude:

```
account_research
contact_research
conversation_intelligence
get_recommended_contacts
find_similar_contacts
find_similar_companies
```

The first three sit on the research side. ZoomInfo's listing describes account and contact research that combines its market data with the user's own CRM and conversation history. The last three concern recommendations and similarity. The listing says that contact recommendations are ML-ranked, meaning ordered by machine learning, and renewal is one of the motions they can be tuned to.